**Two signals that can't tell you a request is yours**

A server deciding whether to serve a request from Anthropic might look at the source address or at the TLS fingerprint, and each has a flaw. The address is common to every Anthropic customer: it confirms the route through Anthropic and says nothing about the sender. The fingerprint, JA3 or JA4 for instance, may change whenever Anthropic updates its software, so don't match on it. Use Anthropic's outbound IP addresses only in combination with some other access control.